HTML artifacts in a hillclimb eval report (claude-api skill, state schema v2) are displayed inside a sandboxed, scrollable iframe, whereas PDFs use the browser's native viewer in a scrollable embed. Images and SVGs appear inline, and JSON, plain text and code are set in a `<pre>`. Links, along with docx, pptx and other files, get a download/open chip. Whatever the style, the reader has a Hide/Show toggle. The choice follows the `kind` field of the `Attachment`: `html`, `pdf`, `image`, `svg`, `json`, `text`, `code`, `url` or `file`.